The base64-only restriction in Claude vision (image input) limits a platform to images that are encoded and embedded in the request body, ruling out URL and Files API `file_id` sources. It applies on three platforms:

- Amazon Bedrock
- Amazon Bedrock (bedrock-runtime)
- Claude Models on Google Cloud (Google managed)

No such restriction is listed for the Claude API, Claude Platform on AWS, Claude Models on Google Cloud (Anthropic managed), or Microsoft Foundry.